The Runway (runway.team) connector for Claude is an integration listed on the claude.com marketplace. Its stated job is to automate, coordinate and monitor a team's mobile app releases. The connector does this by giving AI agents access to the user's Runway instance, so that an agent can work with the team's own Runway setup during mobile release work.